Ingrid, a veterinary nurse, tried to judge an AI assistant's reliability by quizzing it on medieval poetry. Every answer looked convincing, and she realised she could not tell which ones were right.

The Verification Test, an exercise in Claude Academy's Next Token Prediction lesson, fixes that setup. It has the learner choose the task from their own list where they are most confident in their domain expertise, because only an expert can verify what comes back. For Ingrid that is animal care. Before prompting the AI, she writes down five specific, checkable facts from her field. Suitable kinds include a person's job title, a publication date, a statistic, a product specification, a direct quote or a URL. Each must be something she knows to be accurate and can confirm independently.